**Building a retry list from batch errors**

Resending every failed request from a Claude Message Batch unchanged would include ones whose bodies are invalid, and those need fixing first. Server errors, by contrast, can be retried directly. A Python script for the Message Batches API can split the `errored` results into two lists by reading the nested error type and testing it against `invalid_request_error`.

```python
import anthropic

client = anthropic.Anthropic()
to_fix, to_retry = [], []
for result in client.messages.batches.results("msgbatch_01HkcTjaV5uDC8jWR4ZsDV8d"):
    if result.result.type == "errored":
        if result.result.error.error.type == "invalid_request_error":
            to_fix.append(result.custom_id)
        else:
            to_retry.append(result.custom_id)
```